"Let's bill it to the test workspace for now and move it at launch," suggests a developer whose real-estate listing writer for iOS will call Claude with no shipped key.

That plan fails with App Attest, the keyless authentication method for iOS and macOS apps. Each app integration, the app's registration in the Claude Console, belongs to one workspace that can't be changed later. App Attest also doesn't work in a workspace with Anthropic Human Review turned off.

To register, an organization admin opens the App integrations page (`platform.claude.com/keys/app-integrations`) and clicks **Create app integration**. They enter a name, pick the workspace to bill from the **Workspace** dropdown, and enter the Apple Developer Team ID and one or more bundle IDs, up to 32. Clicking **Create app integration** finishes it. The app connects through the Claude for Foundation Models Swift package (beta, OS 27 betas).